Before clicking a long link that a colleague forwarded for the Claude for Outlook rollout, Ingrid, a Global Admin at a manufacturing company, wants to read exactly which permissions it asks for.

The link is the Microsoft Graph consent URL from the claude-for-msft-365-install plugin's consent command:

```
https://login.microsoftonline.com/organizations/v2.0/adminconsent?client_id=c2995f31-11e7-4882-b7a7-ef9def0a0266&scope=https://graph.microsoft.com/Mail.ReadWrite%20https://graph.microsoft.com/Calendars.Read%20https://graph.microsoft.com/People.Read%20https://graph.microsoft.com/User.Read%20offline_access&redirect_uri=https://pivot.claude.ai/auth/callback
```

It points at the `/organizations/v2.0/adminconsent` endpoint on `login.microsoftonline.com`, with the client ID `c2995f31-11e7-4882-b7a7-ef9def0a0266`. The `scope` parameter holds the answer to her question. It requests Mail.ReadWrite, Calendars.Read, People.Read and User.Read, each prefixed with `https://graph.microsoft.com/`, followed by offline_access without that prefix. The redirect goes to `https://pivot.claude.ai/auth/callback`. This consent is needed only when deploying the Outlook manifest; a Global Admin such as Ingrid opens the URL and clicks Accept.